**Q: What exact strings go in the `model` field? One service is on Claude Mythos 5, the other on Claude Opus 5, and both are getting upgraded.**

In Messages API code, the Claude Mythos 5 service moves to Claude Mythos 5.2, and the Claude Opus 5 service can move to Claude Fable 5.2. In Python:

```python
# Claude Mythos 5 service
model = "claude-mythos-5"  # Before
model = "claude-mythos-5-2"  # After

# Claude Opus 5 service
model = "claude-opus-5"  # Before
model = "claude-fable-5-2"  # After
```

Claude Mythos 5.2 is limited to organizations verified through Anthropic's verification programs, such as the Cyber Verification Program, so confirm your access before changing that ID. The new name is only the first step: both migrations include breaking changes, such as the 400 error for forced `tool_choice`.